**allowed_tools for a workflow run in the Claude Agent SDK**

`allowed_tools` lists the tools that the Claude Agent SDK auto-approves. The SDK shows no interactive permission prompts, so tool calls follow the permission rules you configure, and a Claude Code dynamic workflow run should set this list explicitly. One exception can surprise you: a read-only call, such as a `Bash` command that only reads, may succeed even when it is outside the list, because non-interactive runs auto-allow read-only commands and deny the rest. In Python:

```python
options = ClaudeAgentOptions(
    allowed_tools=["Read", "Write", "Edit", "Glob", "Grep", "Workflow"],
    permission_mode="acceptEdits",
)
```